**Once Claude has produced something through Stewdio, I can adjust the details by hand and see how it looks as I go, right?**

Yes. Stewdio's listing in the Claude marketplace says that after describing your piece to Claude, you refine the result "with precise control in Stewdio's visual editor." The adjustments it names are colors, typography, layout and animation timing, and it adds "and much more," so those four are examples and not the full set. The listing also says you can preview your work as you edit. If a product launch animation needs a different color or a change in timing, for instance, you can make the change in Stewdio's editor and check it in the preview.